# Decision guide: which URL and credentials create a Skill on your platform?

The beta Create Skill endpoint uploads a Skill's files as multipart form-data. The examples for all four platforms send `Content-Type: multipart/form-data`, `anthropic-version: 2026-10-21` and `-F 'files[]=@/path/to/file'`. The address and the authentication differ.

**If you call the Claude API directly,** post to `https://api.anthropic.com/v1/skills` and authenticate with `Authorization: Bearer $ANTHROPIC_API_KEY`.

**If you use Claude Platform on AWS,** the region is part of the hostname: `https://aws-external-anthropic.$AWS_REGION.api.aws/v1/skills`. Send `Authorization: Bearer $ANTHROPIC_AWS_API_KEY`, and name the workspace in the header `anthropic-workspace-id: $ANTHROPIC_AWS_WORKSPACE_ID`.

**If you use Google Cloud (Anthropic managed),** the project and the workspace both sit in the path:

```
https://claude.googleapis.com/v1/projects/$ANTHROPIC_GOOGLE_CLOUD_PROJECT/locations/global/workspaces/$ANTHROPIC_GOOGLE_CLOUD_WORKSPACE_ID/invoke/v1/skills
```

The bearer token comes from gcloud: `Authorization: Bearer $(gcloud auth application-default print-access-token)`.

**If you use Microsoft Foundry,** post to `https://$ANTHROPIC_FOUNDRY_RESOURCE.services.ai.azure.com/anthropic/v1/skills`. Foundry is the exception among the four examples, because it authenticates with `api-key: $ANTHROPIC_FOUNDRY_API_KEY` in place of an `Authorization: Bearer` header.

## Headers the endpoint defines

Apart from authentication and content type, Create Skill lists three headers, each marked optional:

- `anthropic-version` takes a string.
- `anthropic-beta` takes an array of AnthropicBeta values.
- `anthropic-workspace-id` takes a string.

Of the four platform examples, only the Claude Platform on AWS request includes `anthropic-workspace-id`, and none of them includes `anthropic-beta`.